**Q: MCP `instructions`: no capability check needed, right? And what's the syntax?**

Right. The server-capabilities reference of the `build-mcp-server` skill, in Anthropic's `mcp-server-dev` plugin, lists `instructions` as implicitly declared by the server, with nothing required of the client, so it always works. The string lands in Claude's system prompt and carries tool-use hints.

In TypeScript, it goes in the second argument of the `McpServer` constructor, separate from the name and version:

```typescript
const server = new McpServer(
  { name: "my-server", version: "1.0.0" },
  { instructions: "Always call search_items before get_item — IDs aren't guessable." },
);
```

Python passes it as a keyword argument to `FastMCP`:

```python
mcp = FastMCP("my-server", instructions="Always call search_items before get_item — IDs aren't guessable.")
```